Before his technicians start using a new add-on, Kwame, an operations lead, likes to write down exactly what it can call. A colleague has asked to connect client security data to Claude, and Kwame wants the complete inventory for his team's notes.

The add-on is the Guardz plugin for Claude, and its marketplace listing shows nine tools:

```
guardz_explain_incident
guardz_explain_issue
guardz_find_identities
guardz_find_tenant
guardz_list_devices
guardz_report_missing_capability
guardz_search_incidents
guardz_search_issues
guardz_search_tenants
```

Every name starts with `guardz_`. Three are search tools, named for incidents, issues and tenants. Two are explain tools, one for an incident and one for an issue, and two are find tools, `guardz_find_identities` and `guardz_find_tenant`. The remaining two are `guardz_list_devices` and `guardz_report_missing_capability`. Kwame can copy these nine names into his notes as the plugin's listed tool set.